**Control flow for a Claude bash tool handler, in Python?**

Two branches, with `restart` checked first. For the Claude API bash tool (`bash_20250124`), `tool_use.input` is either `{"restart": true}` or `{"command": "<string>"}`. On a restart, reset the shell session and return a confirmation string. Otherwise, run the command and return stdout and stderr combined.

```python
def handle_bash(tool_input, session):
    if tool_input.get("restart"):
        session.reset()
        return "Shell session restarted"
    stdout, stderr = session.run(tool_input["command"])
    return stdout + stderr
```

`session` stands for your own object, since your application maintains the shell between turns. The returned string becomes the content of the `tool_result`. Commands are untrusted model output, so `session.run` should execute them in an isolated environment (container, VM or restricted user), with an allowlist of executables, shell operators rejected, timeouts, resource limits and logging.